When a bid page fails to load, an auction-watching tool correctly holds back the browser actions that Claude queued behind it. For each one it returns the first failure's error message again, and a code reviewer asks whether any wording will do.

The wording is fixed. With the browser use tool, a call that was passed over because an earlier call in the turn failed must be answered with exactly `Not executed: an earlier action in this turn failed.` The answer is also flagged as an error and repeats the `toolset_name` from the call. A Python loop written by hand around the SDK's beta browser toolset builds it like this, where `call` is the skipped `tool_use` block:

```python
{
    "type": "tool_result",
    "tool_use_id": call.id,
    "toolset_name": call.toolset_name,
    "content": "Not executed: an earlier action in this turn failed.",
    "is_error": True,
}
```

Only the call that really failed carries its own error text. TypeScript loops send the same fields and the same sentence.